`sandbox.excludedCommands` lets listed commands run outside Claude Code's Bash sandbox, but a directory change can cancel the exclusion. Claude Code can keep a call sandboxed when it contains `cd`, `pushd`, or `popd`, wherever the command appears in the call. Under a `docker *` entry, this call stays sandboxed:

```bash
cd build && docker compose up
```

Adding a `cd` entry to the list doesn't change that result.